**Paperform plugin for Claude: what's in it?**

One connector and seven skills. The connector, named Paperform, connects to `api.paperform.app`. Each skill covers one kind of task:

- `build-a-form` builds a new form from a description.
- `build-a-workflow` builds a Stepper workflow that acts on a trigger.
- `client-onboarding` sets up an onboarding flow across Paperform, Stepper and Papersign.
- `document-to-form` turns a PDF, document or pasted text into an online form.
- `event-registration-with-payment` builds a registration form that takes payment.
- `send-for-signature` prepares a Papersign document and sends it for e-signature after explicit confirmation.
- `summarise-responses` summarises a form's submissions.